A second `POST /v1/organizations/users/{user_id}/sign_out` request (beta, Admin API) is sometimes needed after a Claude Enterprise member loses a device. Send it after 5 minutes if the audit log export or Activity Feed shows a sign-in later than the first request, or if the person was signing in to an app such as Claude Code. When the request can't be sent, use **Sign out everywhere** again. Tell the member beforehand, since the repeat also ends any session they have started since.